**Q: What kinds of Claude skills do people usually build?**

In "The Complete Guide to Building Skills for Claude," Anthropic says it has observed three common use case categories. The first is document & asset creation, for consistent, high-quality output such as documents, presentations, apps, designs and code. The second is workflow automation, for multi-step processes that benefit from a consistent methodology. The third is MCP enhancement, where a skill adds workflow guidance to the tool access that an MCP server provides. Each category comes with a real example in the guide: the frontend-design skill, the skill-creator skill and Sentry's sentry-code-review skill, in that order.